Finding a Creative Cloud asset, getting a summary of a document, and managing files can each be done directly from a conversation with Claude when the right plugin has been added. The Claude marketplace listing gathers these tasks under the heading "Search, organize, and summarize content". That heading is one of the key capabilities of Adobe's plugin, Adobe for Claude.